Kenji, a build engineer, has been asked to switch on lint rules that understand TypeScript types, and he needs to know which files get checked, which folder is skipped, and where the TypeScript settings are referenced. His project uses the React + TypeScript + Vite template from anthropics/riv2025-long-horizon-coding-agent-demo, an archived Anthropic repository made for the AWS re:Invent 2025 demo and no longer maintained. The template's README shows this shape for the type-aware ESLint configuration:

```js
export default tseslint.config([
  globalIgnores(['dist']),
  {
    files: ['**/*.{ts,tsx}'],
    extends: [
      ...tseslint.configs.recommendedTypeChecked,
    ],
    languageOptions: {
      parserOptions: {
        project: ['./tsconfig.node.json', './tsconfig.app.json'],
        tsconfigRootDir: import.meta.dirname,
      },
    },
  },
])
```

`globalIgnores(['dist'])` leaves out `dist`, and `files` covers `.ts` and `.tsx` files. Under `languageOptions.parserOptions`, `project` lists both tsconfig files and `tsconfigRootDir` is set to `import.meta.dirname`.